**Once a user has joined a Zoom Video SDK session on the web, I can go straight to starting the cloud recording without checking anything. Correct?**

Not according to the Zoom plugin's Video SDK for Web recording guide, which advises calling `recordingClient.canStartRecording()` first. The reason it gives is that recording must be enabled on the Zoom account. You get the recording client from `client.getRecordingClient()` after joining the session, and the check tells you whether cloud recording is available before you call `startCloudRecording()`:

```javascript
const recordingClient = client.getRecordingClient();
const canRecord = recordingClient.canStartRecording();

if (!canRecord) {
  console.log('Cloud recording not enabled for this session');
}
```

The guide's React example stores the same result in its `canRecord` state and hides the recording buttons when it is false.